Seven specialized skills make up the guidance in one toolkit for Claude Code plugin authors. Someone writing hooks, integrating an MCP server, creating slash commands, developing agents or authoring skills finds that subject covered, and so does someone deciding on a plugin's structure and settings. The package that holds these 7 skills is the Plugin Developer Toolkit, found in the claude.com plugin marketplace as plugin-dev.